**Avoiding a confirmation prompt on every loop iteration in MCP**

A model-written script that files one ticket per unique error calls the same Model Context Protocol (MCP) tool repeatedly, and a prompt per iteration would interrupt the user each time. A host using programmatic tool calling (code mode) may instead accept one grant, for example "allow `ticketing_createIssue` for this script run", covering a TypeScript call like this inside the loop:

```typescript
await ticketing_createIssue({
  title: `Error: ${message}`,
  priority: "high",
});
```

Each call must still be evaluated against that grant by the host acting as broker. Such a grant is known as categorical approval.